**`fast-mode-2026-02-01`, `thinking-binding-controls-2026-08-01` and the beta-matching rule**

`fast-mode-2026-02-01` may differ between a refused request and its fallback credit retry on the Claude API, and a retry on Claude Models on Google Cloud (Google managed) must leave it out. `thinking-binding-controls-2026-08-01` may differ too, except on Google managed and Amazon Bedrock. The `server-side-fallback` and `fallback-credit` betas are also exempt, although the retry needs one of them. Every other beta has to match. Fallback credit (beta) lets a refused request be retried on another model without paying to cache the conversation twice, and switching models is no reason to add or drop a beta.